**Project deletion at the end of a retention period (Claude Enterprise)**

The custom retention period for projects on a Claude Enterprise plan ends with the deletion of the project itself. All projects that reach the end of the period are deleted, including any chats and artifacts within those projects. The period is measured from the time the project was last updated, and data removed this way is permanently deleted and cannot be recovered.